# Review checklist for a restock session

Anyone reading through a run of the restock skill, part of Anthropic's Small Business plugin, can test it against what the skill tells Claude to do. Four checks follow.

**Every figure is grounded.** Sales velocity (an item's rate of sale), lead time and stockout date must never be invented. Where an item has too little history to support them, the plan should say so by SKU, item by item.

**The format matches the owner's setting.** The plan should follow the `Output preference` stored in the `## Business context` block, a rule shared through `../../shared/artifact-style.md`. The visual artifact is the default form. An owner who chose "best for skill" also gets the visual artifact, since a buy decision is not prose. A markdown file is wrong if it was produced as a default.

**Requests for other tools were routed properly.** The connectors the skill lists are its tested paths and do not limit what can be used. If the owner asked for a tool that was unlisted or not connected, the expected response is an offer of `build-connector`. That route checks the connector directory, uses Zapier otherwise, and involves no hand-built work against a raw API. A tool added this way remains under the same approval gates as any optional connector.

**Closing offers were restrained.** The ceiling is three, and nothing the owner declined earlier in the session should return. The named options are `/pay-the-bills` for when bills arrive, `cash-flow-snapshot` for the effect of committed orders on the next 60 days, and `/close-month` for the end of the period.